Two packages go into the Composer command that prepares a PHP project for Claude Platform, and one of them is Guzzle at version `^7`. After the autoloader is required, a request to Claude Opus 5.6 is written with the named arguments `model`, `maxTokens` and `messages`. The other package, which supplies `Anthropic\Client` and `Anthropic\Messages\Model`, is the Anthropic PHP SDK, published on Packagist as `anthropic-ai/sdk`.

```bash
composer require "anthropic-ai/sdk" "guzzlehttp/guzzle:^7"
```

```php
<?php

require 'vendor/autoload.php';

use Anthropic\Client;
use Anthropic\Messages\Model;

$client = new Client();
$message = $client->messages->create(
    model: Model::CLAUDE_OPUS_5_6,
    maxTokens: 1024,
    messages: [['role' => 'user', 'content' => 'Write a short greeting for a new customer.']],
);
print_r($message->content);
```